# Run diary: four cases from a Claude travel-assistant eval

This illustrative diary follows a runner using the `/claude-api build-eval` layout, which has three destinations. `results.jsonl` takes one JSON object per case, `traces/<id>_rep<k>.json` takes that case's full conversation, and `errors.jsonl` takes one line for each attempt that failed before yielding something to score.

**Case `trip-01`.** The app answered and the grader scored it. The row records `prompt_id`, the complete `prompt`, `status: "ok"` and `tags` of `["itinerary", "easy"]`. It will appear under the "itinerary" header, since `tags[0]` groups the eval table, with "easy" as a chip by the prompt. The annotator's raw note went into `meta`, which the report carries but does not display.

**Case `trip-02`.** A two-week plan ran into `max_tokens`. The row still goes to `results.jsonl`, with its `stop_reason` and `status: "truncated"`. The report will count it but keep it out of the means, so a cut-off answer is not marked wrong.

**Case `trip-03`.** The flight-lookup tool raised an exception. Nothing scorable existed, so a line went to `errors.jsonl` with the failure class and retry count. Leaving `results.jsonl` untouched keeps the `(case, rep)` key free, and a resumed run will try the case again.

**Case `trip-04`.** The model call finished, then the grader crashed. This is also an `errors.jsonl` line, and because the call completed it includes `model` and `usage`. A zero in `results.jsonl` would have blamed the model for a grader bug.

The same sidecar would receive API errors that outlast retries, wall-clock ceiling hits and served-model mismatches. In the report, the variant's error count of two appears next to its case count.